While reading through automation left by a former colleague, an IT administrator at a publishing house finds requests to `/v1/organizations/tunnels`. A newer teammate's code uses `/v1/tunnels` instead, and she needs to decide which path the team should standardize on.

The Claude API's Tunnels API, at `/v1/tunnels`, is the one to move toward. It supersedes the Admin API endpoints at `/v1/organizations/tunnels`. The older endpoints remain available during a migration window, so the inherited automation does not have to be rewritten overnight, but it should be scheduled for porting.

Two conditions come with the move. The Tunnels API is in research preview and may change without a deprecation period, and it requires the `anthropic-beta: mcp-tunnels-2026-06-22` header. A ported certificate lookup, for example, becomes `GET /v1/tunnels/{tunnel_id}/certificates/{certificate_id}` sent with that header.